**A copyright triage in sequence, from fair use to the closing tree**

The infringement-triage skill in the ip-legal plugin of Anthropic's claude-for-legal repository covers four modes: trademark, copyright, patent and trade secret. The stages below follow a copyright-mode run about hosted content, in a matter that is active, as the skill's instructions to Claude lay it out.

**Stage one: the factors.** Claude walks ownership, registration, access, substantial similarity, fair use and, if applicable, the DMCA safe harbor. Fair use is flagged and left undecided as a matter of law. The skill treats it as fact-intensive and reserves it for the attorney, with the court having the final word.

**Stage two: the record.** The memo is written out, and because a matter is active, Claude is to append a one-line entry to that matter's `history.md`.

**Stage three: the offer.** Four conditions govern a takedown offer. The triage must point toward an assertion, the posture in the practice profile (the team's recorded enforcement settings) must support it, the mode must be copyright, and the accused material must be hosted content. When all four hold, the wording is: "Want me to prepare a DMCA takedown? Run `/ip-legal:takedown`."

**Stage four: the close.** The run ends with the next-steps decision tree defined under `## Outputs` in the plugin's CLAUDE.md. Five branches come by default:

- draft the X
- escalate
- get more facts
- watch and wait
- something else

Claude is not locked into this list and is told to customize the options to what the triage just produced. In the skill's words, "The tree is the output; the lawyer picks."